**Network access and Git for Claude Desktop's Salesforce connection**

An IT team preparing devices for the Salesforce plugin has to allow outbound HTTPS to three destinations on every version of Claude Desktop: the organization's Salesforce login host, `api.salesforce.com` and `github.com`. Some devices also need Git installed so that they can fetch the plugin's marketplace. That Git requirement applies to devices whose Claude Desktop version is older than 20.12914.0.